An online wine shop's assistant should look up reviews on the web and check the shop's own cellar. The developer finished describing the cellar function, then began drafting a matching list of arguments for searching the web.

That second draft is unnecessary, because the two kinds of tool are declared differently in the `tools` list of a Claude API request. Web search is a server tool that Anthropic runs, declared with a versioned `type` and a `name`. The cellar check is the developer's own function, declared with a `name`, a `description` and an `input_schema`. In Python:

```python
tools = [
    {"type": "web_search_20260209", "name": "web_search"},
    {
        "name": "check_cellar",
        "description": "Check how many bottles of a given wine are in stock.",
        "input_schema": {
            "type": "object",
            "properties": {"wine": {"type": "string", "description": "Wine name and vintage"}},
            "required": ["wine"],
        },
    },
]
```

The shop's code executes `check_cellar` whenever a `tool_use` block names it.